**Our backend needs only the files from one particular Claude Managed Agents run. How do I narrow the listing in Python?**

Pass the session's ID as `scope_id`, together with the Managed Agents beta flag:

```python
files = client.beta.files.list(
    scope_id=session.id,
    betas=["managed-agents-2026-04-01"],
)
```

What the agent wrote to `/mnt/session/outputs/` during that session shows up in this list and can then be downloaded, so that is the directory to have the agent save its results in. Two details affect what you see. The scoped list also holds any input files you mounted, which you can skip by checking `downloadable`. Output files can also take about 1 to 3 seconds to appear after `session.status_idle`, so retry once or twice if the list is empty.